Maximum Skills for each request is a Claude API limit set at 20. It counts the Agent Skills, folders of instructions, scripts and resources, that a single Messages API request specifies in its `container`. Within that limit the listed Skills compose, meaning they work together on complex workflows such as Excel data analysis followed by a PowerPoint presentation. The request must include the code execution tool, and Skills that go unused should be left out since they affect performance.